**A conversation about a shared request builder in PHP**

Two developers were looking at a helper that assembles arguments for `$client->messages->create(...)` in the Anthropic PHP SDK. It served several Claude models and always added the same line:

```php
thinking: ['type' => 'enabled', 'budgetTokens' => 1000],
```

"That number is wrong even where the shape is right," Dana said. "A fixed thinking budget belongs to models older than Claude 4.6, and for them it has to be 1024 or more and less than `maxTokens`."

Ilya asked what happened on newer models. Dana explained that Opus 4.6 and Sonnet 4.6 treat the budget as deprecated, and that Fable and Mythos 5/5.1/5.2, Opus 4.7+ and Sonnet 5+ have removed it and answer with a 400. All of those should get `['type' => 'adaptive']`, which leaves the timing and amount of thinking to Claude.

They split the helper:

```php
$thinking = $isOlderThanClaude46
    ? ['type' => 'enabled', 'budgetTokens' => 4096] // below maxTokens: 16000
    : ['type' => 'adaptive'];
```

Ilya then raised prompt caching. The helper receives different prompts from different callers, and he did not want to search for the final block by hand. Dana pointed to the top-level `cacheControl:` argument of `messages->create(...)`, which puts the cache marker on the last cacheable block automatically. For callers that want to mark a system prompt themselves, she added, `system:` takes an array of text blocks, and the last one gets `'cacheControl' => ['type' => 'ephemeral']`. They agreed to confirm the result by reading `cacheCreationInputTokens` and `cacheReadInputTokens` from `$message->usage`.